Claude Models on Google Cloud comes in two offerings, and they differ on effort, the setting for how many tokens Claude spends. The Anthropic managed offering lists effort for the Messages API and for Managed Agents, with an identical set of 18 models for each. The Google managed offering lists effort for the Messages API only and has no Managed Agents entry.